Asking the analyst something, creating a conversation, listing conversations and getting a conversation's history correspond by name to four tools in one Claude plugin. Their exact identifiers are `ask_orion`, `create_conversation`, `list_conversations` and `get_conversation_history`. The plugin providing them is Orion by Gravity, whose marketplace page is claude.com/marketplace/plugins/orion.